**Auto mode and plan mode on a connected computer**

Auto mode, a Claude Code permission mode, has Claude run commands and edit files without asking first when a cloud session is connected to your computer through Claude Desktop. Plan mode can also run commands without asking, on macOS or Linux. The folder you allowed doesn't confine Claude either: commands start there, but files outside it remain reachable. Know these effects before you select **Allow** on the folder request.